Priya leaves Claude Code refactoring a data pipeline overnight on her Linux workstation and returns to a finished job. She launched it with `srt claude`, which runs the whole Claude Code process inside the sandbox runtime (`@anthropic-ai/sandbox-runtime`, a beta research preview). She wonders whether she still has anything to check.

She has two checks to make. After any unattended run in the sandbox runtime, she should review the paths she kept writable, such as the project directory and `~/.claude`. Because she is on Linux, she should also review anything the session created, and the same applies on WSL2. On those platforms the runtime builds its deny list once at launch, so it does not cover things made later by `git init`, `git clone`, or scaffolding. On macOS, the denies are checked when each write happens, so they also cover nested files and repositories created during the session.